Product Discernment, Process Discernment and Performance Discernment are the three types of Discernment, the evaluation competency in the AI Fluency framework from Claude Academy's AI Fluency Framework Foundations course. Product Discernment evaluates the quality of AI outputs. Process Discernment assesses how the AI approached the task. Performance Discernment evaluates how the AI behaved during the interaction itself.